An investigator planning a multi-site study worries that the line "patients with the disease" could be read differently at every hospital. He wants the draft to say how the condition is established.

The clinical-trial-protocol skill in Anthropic's GitHub repository anthropics/healthcare has Claude open the inclusion criteria of Section 5.1 with 2-3 diagnostic or disease criteria. These state that the diagnosis is confirmed and specify how: histologically (by examining tissue), by imaging, or by clinical criteria, with the staging system named. They also set the disease stage or severity required, specifying measurable disease if applicable. Where it is relevant, they add the duration of disease. This follows a quality principle that Step 2 tells Claude to internalize, "specific over generic." The investigator still needs expert review of the result, since the skill produces preliminary protocols only.